The GLG plugin for Claude includes tools that go beyond its call and library tools. Search Experts and Expert Profile concern experts, while RSVP to Event concerns events. Two more, My Projects and My Account, are also listed on the plugin's page in the Claude marketplace. These five are among the 13 tools that GLG's listing shows.